Twelve choir directors signed up to preview a rehearsal-plan generator, and two of them offered to allow $200 a month of Claude usage on their own organizations' accounts. Neither the headcount nor the amount fits a Linked billing app that isn't live yet.

Linked billing, in beta on the Claude API, lets a customer link an organization to your app so that Anthropic charges it for the requests you bill there. Before the app is live, only people on its **Test users** list can link, and that list holds up to 10 people. Each app keeps its own list. Every person who links during this period must also set a monthly spend cap of $50 USD or less. The developer should pick at most ten directors and tell each one to choose a cap no higher than $50.